**Q: What kinds of examples does the data-sharing exercise in AI Fluency for Scientists use? I want to know if they resemble real lab situations.**

The beta Claude Academy course gives you seven cases to sort:

- A collaborator's unpublished data, emailed to you
- An error message screenshot with patient sample IDs in the background
- Your lab's own mouse cell line results, with no outside agreements
- Human genomic data held under a controlled-access agreement
- A rare disease study table with names removed but ages and dates kept
- A result your lab may want to patent
- A script containing a password or API key

Each goes into share it, change it first, ask first, or don't share it. You assume your institution has approved an AI tool for unpublished research, but not for patient data.